**Q: My laptop isn't managed by IT. Can I still get `/login` to point at our team's Claude apps gateway from my own settings?**

Yes. As of Claude Code 2.1.295, two settings are honored in your own user settings: `forceLoginMethod: "gateway"` and `forceLoginGatewayUrl`. With them in place, running `/login` opens on the Claude apps gateway you named. The support has a condition attached: it applies on machines that have no managed settings. Your unmanaged laptop fits that description, so you can add both keys yourself, with `forceLoginGatewayUrl` identifying your team's gateway.